**`The sandbox could not create <dir>, a folder it must protect from the command, because the temp disk is full`**

Claude Code shows this message when its sandbox cannot create a folder that it has to protect from the command Claude is running. The `<dir>` placeholder names that folder, and the stated cause is a full temp disk. To recover, free space on the temp disk or repair it. Once the disk is usable again, have Claude run the same command a second time.